A spinner in Dmitri's help desk app sometimes never stops. It happens when a user interrupts the agent halfway through a reply, or when an error cuts the reply short. His code shows a live preview and waits for the finished message before it clears the spinner.

Dmitri reads Stream Session Thread Events, the beta Managed Agents endpoint of the Claude API, with previews requested through `event_deltas[]`:

```
GET /v1/sessions/{session_id}/threads/{thread_id}/stream?event_deltas[]=agent.message
```

On this stream, a model request that ends early because of an error or an interrupt produces no final event, so his code waits for something that will not come. The request's terminal `span.model_request_end` event closes the preview instead. The fix is to end the preview in two cases: when the final event arrives with the complete content, or when `span.model_request_end` arrives without one.